Every week, Walter, a transit planner, starts a fresh conversation about the same corridor study and explains the background again: how he wants memos written and which materials matter. He keeps that explanation in a text file for pasting.

Projects in Claude Desktop connected to Claude for Government suit this kind of work, because they keep ongoing work in one place. A project holds the user's instructions and folders for Claude to read. With his memo preferences as the project's instructions and the study folder in the project, Walter opens the project and types what he needs that week. In versions before version 4 where Cowork, the choice for folder work, appears as a tab, his projects are on that tab.